The graded results for an invoice-extraction tool are on disk, and its developer has started pasting rows into a spreadsheet to read them. The `/claude-api build-eval` workflow of the claude-api skill already includes a builder that turns those results into `report.html`. It runs with Node against the flow directory, the folder holding one eval's results:

```bash
R="<base directory>/shared/evals/report"
B="$R/build-report.mjs"; [ -f "$B" ] || B="$R/build-report-lite.mjs"
node "$B" .claude/hillclimb/<flow>/
```

`<base directory>` is the "Base directory for this skill" shown when the skill loads, and `<flow>` names the eval. The second line chooses the full builder, `build-report.mjs`, when that file exists and falls back to `build-report-lite.mjs` when it doesn't, so the same command works in either case.